Client-side direct execution is a way to implement programmatic tool calling, where Claude calls tools from code, on a developer's own infrastructure. The developer gives Claude a code execution tool and describes the functions available in that environment. When Claude calls the tool with code, the application runs it locally where those functions are defined. The approach needs minimal re-architecting and gives full control over the environment and instructions. Its drawbacks are that untrusted code runs outside a sandbox and that tool calls can be vectors for code injection.